During a design review, Kwame asks what happens if someone on the network swaps the description that his chat client downloads before connecting to a remote MCP server. His prototype fetches it over plain HTTP and believes every field.

Two things should change. The download is an MCP Server Card, a public metadata document about a remote Model Context Protocol server, and under SEP-2127 (created 2026-01-21, now Final) cards SHOULD be served over HTTPS with certificate validation. Kwame's client should fetch over HTTPS and validate the certificate.

It should also treat the card as advisory. Clients verify a card's claims against live runtime metadata after connecting, and for that reason a compromised card primarily affects discoverability rather than security. A client that skips the comparison departs from the behavior on which that conclusion rests.